An agent loop that trims assistant turns or answers every tool ID it sees will mishandle on-demand tool loading in the Claude API. The follow-up request has three parts: the assistant's content echoed without edits, a user message with a `tool_result` for the discovered tool (an ID like `toolu_01XYZ789`), and the identical `tools` array, deferred definitions included. Replying to an ID that begins with `srvtoolu_` gets the request rejected, since Anthropic's servers already ran that call. These rules apply to the tool search tool, whose call and results appear as `server_tool_use` and `tool_search_tool_result` blocks.